**Q: I ran `/exit` in a background session, so it's stopped now, right? It had a `/loop` going.**

No, it's still running. Detaching from a Claude Code background session never stops it, and `/exit` is one of the ways to detach, along with `←`, `Ctrl+Z`, double `Ctrl+C` and double `Ctrl+D`.

Your loop is alive too. If you leave while a `/loop` is waiting for its next iteration, that iteration begins on schedule without you, so stop the loop before detaching if you don't want it to continue.

To actually end the session from inside, attach again and run:

```
/stop
```

Background sessions are listed in agent view (`claude agents`), which is in research preview.